**When the Claude Science link stops working under WSL**

A link that no longer loads calls for `claude-science status` first. If Claude Science is still running under Windows Subsystem for Linux (WSL), a new link comes from:

```bash
claude-science url
```

Open it in a Windows browser. The same command answers the message `daemon already running`. A WSL shutdown such as `wsl --shutdown` stops the app, and `claude-science serve --port 8765 --no-browser` in the Ubuntu terminal brings it back. A taken port produces `port 8765 is already in use`, solved by another port like `--port 8080`. Access to this closed app ran until December 16, 2026 (Enterprise: January 8, 2027).